**We're a payer with our own exclusion and credentialing lists. How does the fraud-detection skill use them together with the public OIG and CMS lists?**

Anthropic's anthropics/healthcare fraud-detection skill merges them through an overlay. The `leie` and `revoked_providers` tables are identity-keyed, meaning keyed by NPI. The payer's own exclusion and credentialing rows live in the `*_overlay` tables of `corpus.duckdb`, and they are merged onto `ctx.leie` and `ctx.revoked` at `buildContext()` time.

For detectors D3 and D10, `source-row.js` pulls rows from these overlay-merged Maps rather than from the public `reference.duckdb`. As a result, payer-supplied rows resolve alongside the OIG and CMS lists.

Code-keyed tables work differently. The mue, ptp, pfs, aoc and coverage tables use real HCPCS/ICD-10 codes and pull straight from DuckDB.